**Q: A spend limit call to the Claude Enterprise Admin API failed, and I want to contact support. What should I give them, and where in the response is it?**

Quote the `request_id` from the error body. It is always present, and it is the value to cite when contacting support. Error bodies from the Claude Enterprise Admin API have this shape:

```json
{"type": "error", "error": {"type": "<error_type>", "message": "..."}, "request_id": "req_..."}
```

`request_id` sits at the top level, next to `type` and `error`. Inside `error`, the `type` field depends on the HTTP status, for example `permission_error` for a 403, and `message` holds the specific text. The API is in public beta and available to organizations on Enterprise plans with usage credits enabled.